# Review: sorting a draft of Claude Cowork global instructions

A colleague asked for comments on this draft before saving it as global instructions in Claude Cowork:

> I'm an account manager at a software company. This is for the Northwind account, where I prepare meeting briefs and follow-ups. Work from my Northwind meeting-notes folder.

**Comment 1: remember the scope.** Global instructions are written once in Settings, and Claude references them during all sessions, chats and scheduled tasks alike. Each line should therefore make sense for all of your Cowork work.

**Comment 2: keep the first sentence.** Who you are and what you do is one of the things this brief should contain.

**Comment 3: move the second sentence.** It describes the purpose of a single stream of work. Create a project, a workspace for that stream, and put the sentence in its instructions. Project instructions work the way global ones do but are scoped to that one project.

**Comment 4: move the third sentence too.** A folder to work from is project *context*, meaning one or more folders or links that Claude should use. Once the folder is added there, every conversation in the project can access it.

**Comment 5: two subjects are missing.** List your shorthand and acronyms, so that Claude needn't ask what a phrase like "the QBR deck" refers to. Also say how output should arrive, covering format, length and tone.

A revised global brief:

> I'm an account manager at a software company. "The QBR deck" means our quarterly review slides. Keep briefs concise and lead with the recommendation.